**Q: Quickest way to see Anthropic Ruby SDK spans in my terminal?**

Register an OpenTelemetry tracer provider that exports to the console, then create the client:

```ruby
require "anthropic"
require "opentelemetry/sdk"

OpenTelemetry::SDK.configure do |config|
  config.add_span_processor(
    OpenTelemetry::SDK::Trace::Export::SimpleSpanProcessor.new(
      OpenTelemetry::SDK::Trace::Export::ConsoleSpanExporter.new
    )
  )
end

client = Anthropic::Client.new
```

A span is the trace record of one operation. Here `ConsoleSpanExporter` is the piece that prints each span, `SimpleSpanProcessor` wraps that exporter, and `config.add_span_processor` attaches the processor during configuration. The client in this setup is a plain `Anthropic::Client.new` with no tracing arguments. Run the configure block before the first Claude API call that should be traced.